# Symptom guide: missing or late callbacks in the Zoom Windows SDK

The Zoom plugin for Claude (`partner-built/zoom-plugin` in anthropics/knowledge-work-plugins) includes a troubleshooting guide on the Windows message loop, the cycle that takes messages off an application's queue and dispatches them so that SDK callbacks run. It links four symptoms to that loop.

**Authentication times out.** The guide says the usual cause is a missing message loop.

**Joining a meeting times out.** The guide traces this to the same cause.

**No video frames arrive.** Check the message loop inside the main application loop.

**Callbacks arrive late.** Make sure messages are processed often enough.

To see whether messages are flowing, the guide offers a debug helper. It empties the queue, passes every message through `TranslateMessage` and `DispatchMessage`, keeps a count, and prints a line only when at least one message was handled, so idle passes stay silent.

```cpp
void ProcessMessagesWithDebug() {
    MSG msg;
    int messageCount = 0;
    while (PeekMessage(&msg, NULL, 0, 0, PM_REMOVE)) {
        messageCount++;
        TranslateMessage(&msg);
        DispatchMessage(&msg);
    }
    if (messageCount > 0) {
        std::cout << "Processed " << messageCount << " messages" << std::endl;
    }
}
```

A developer who searches the Zoom SDK documentation for this requirement will not find it mentioned, according to the guide, which offers four explanations. Knowledge of message pumps is assumed among Windows developers. The sample code does use a pump, but in patterns that might not be obvious. An app that already has a message loop works fine, so the requirement is not stated explicitly. And the issue is platform-specific, affecting only the Windows SDK.